**The Plugins page in Claude Desktop for Claude for Government**

The Plugins page shows the plugins already installed in Claude Desktop connected to Claude for Government. A plugin is a package of skills and commands. Opening an installed plugin displays its skills and gives the user a control to switch it on or off. The page also works as a catalog: users can look through the plugins their organization offers and install the ones they want.